While wiring automatic conversation summaries into a podcast show-notes assistant, a developer defined one constant and reused it in two places in his Python request, since both strings looked like the same name and date.

They are spelled differently. Threshold compaction, which has the Claude API summarize older context once input tokens reach a threshold, is in beta and requires a beta header written with hyphens: `compact-2026-01-12`. The edit type has one underscore and an unbroken date: `compact_20260112`. In the Python SDK, the header goes in `betas` and the edit type goes in `context_management`:

```python
response = client.beta.messages.create(
    betas=["compact-2026-01-12"],
    model="claude-opus-5-6",
    max_tokens=16000,
    messages=messages,
    context_management={"edits": [{"type": "compact_20260112"}]},
)
```

He needs two constants, one for each spelling. The call also goes through `client.beta.messages.create`, the beta form of the Messages API method.